**Q: Given one deployment run object, how can I tell if cron started it or a person did?**

Read `trigger_context.type`. On a Managed Agents deployment run (Claude API, beta, listed by `GET /v1/deployment_runs`), `trigger_context` takes one of two shapes. A run fired by the deployment's cron schedule has `type: "schedule"` plus a `scheduled_at` timestamp:

```json
"trigger_context": {
  "scheduled_at": "2019-12-27T18:11:19.117Z",
  "type": "schedule"
}
```

A run started manually, by creating a session directly against the deployment, has only the type:

```json
"trigger_context": { "type": "manual" }
```

Branch on `type` before reading `scheduled_at`, since that timestamp belongs to the schedule variant only.